**Which secrets need replacing once a sandbox is down?**

Every one that was readable from inside the sandbox. On self-hosted Claude Managed Agents, the test is whether the sandbox could read the credential. A polling worker's environment key is one example. Pay attention to the server API key as well, because code in possession of it is able to unpause agents. Handling these is the last step of a manual sandbox stop, called revoking and replacing credentials.